# Reverse lookup: every road to `status: "failed"` in Security posture results

Most `status` values in the Compliance API's Security posture response have a single explanation. The value `failed` has several, and the entry often cannot tell them apart, because the attestations (saved human verdicts) behind some of them are left out of the response.

Start by finding the kind of control. The response has no field for it, and `failed` appears on automatic and manual controls alike. A `null` `current_value` on a `failed` entry marks a manual control.

| Kind | What happened | Security posture page |
| --- | --- | --- |
| Manual | Failed (`control_failed`) is in effect | Failed |
| Automatic | The check fails, and no attestation is in effect | Failed |
| Automatic | The check passes, but Failed is in effect | Failed |
| Automatic | The check gives `failed`, and Failed is in effect | Failed |
| Automatic | The check fails, and Completed is in effect | Passed |

Failed attestations never appear on any kind of control. When the check already fails, a Failed attestation leaves the check's status alone, so `review` stays `review`. A Completed attestation acts differently: on a failing automatic control it produces `failed` even where the check alone gives `review`. Completed is visible only on manual controls, as `attested_completed` rated `passed`; on a passing automatic control it is hidden and the check's status remains.

The last row is one of two places where the `rating` and the page's label disagree. The other is `attestation_not_enabled`, rated `not_attested` and displayed as Descriptive.

A `null` `attestation` on a `failed` entry is therefore no evidence that nobody attested. Whatever the response shows on an automatic control is an accepted risk, and the Activity Feed also records the kinds that it omits.